**What the computer use app list updates report**

`claude_computer_use_denied_apps_changed` and `claude_computer_use_allowed_apps_changed` are the Compliance API updates for an organization's denied and allowed app lists for computer use. Each gives only the number of app IDs on the list, and one app can have several IDs. The entries never include the IDs themselves or what was added or removed, so the number can stay the same across a change, as it does here:

```json
{
  "type": "claude_computer_use_denied_apps_changed",
  "current_value": 4,
  "previous_value": 4
}
```